Python comes in four versions in the cloud sandboxes of Claude Managed Agents (beta): 3.10, 3.11, 3.12 and 3.13. Version 3.11 is the default, which means the `python3` command runs it. Every other version is started by its own command. The installed package managers are pip, uv and Poetry.

```bash
python3 app.py      # runs on Python 3.11, the default
python3.12 app.py   # runs on Python 3.12
```